Whose backing does a project manager at a grocery chain need before rolling out new software to stores and head office? For AI, Anthropic's Enterprise AI Transformation Guide for Retail answers with a list of nine groups. They are executive leadership (CEO, CFO, COO), who control resources and priorities; merchandising and product leadership; marketing leadership; store operations leadership; technology leadership (CIO, CTO, Chief Digital Officer); supply chain and logistics; customer service leadership; department heads in key pilot areas, who can champion adoption within their teams; and frontline staff. That last group covers store associates, customer service representatives, category managers and digital marketers. According to the guide, these frontline staff "will ultimately determine whether AI tools succeed or fail," so the project manager's outreach has to reach the shop floor as well as the executives.